Do you need separate steps to authenticate a Claude Managed Agents (beta) webhook and to parse its body? Not in any Anthropic SDK other than C#. A single call does both, and it fails with an error when the signature doesn't check out or the payload is older than 5 minutes. A retried delivery won't be refused as stale, because its `webhook-timestamp` header is fresh on every retry. That call is `unwrap()`, which Go writes as `Unwrap()` and Rust calls `verify()`.